**Q: My parser crashed looking for `assessment` on a plugin whose scan status is `errored`, and `reason` is `null`. Will the values fill in if I wait a day?**

Not necessarily. In the Claude Enterprise Plugins API, a plugin whose `content_scan.status` is `errored` has no `assessment`, so your parser must handle its absence and check `status` separately.

As for the `null` `reason`, it stays that way while the compliance configuration that prevented the scan is in place. Waiting alone doesn't change that. A security inventory that flags `errored` plugins for review will therefore flag this one on every run for as long as the configuration remains, so expect the repeated flag in your reports.